**`Claude Code started without` warning**

In a Claude Code self-hosted runner's log, a `[runner:warn]` line containing `Claude Code started without` means your wrapper script or `command` hook dropped a variable or file descriptor that the runner passes, or started an older Claude Code. Follow the advice it prints. The line can appear under an earlier session's ID, so search the log since the runner last started. Look for it when auto mode's `auto mode server check` line is missing, a check needing v2.1.341 or later on runner and session. Self-hosted environments are in public beta on Team and Enterprise plans.